**Client toolset restrictions on browser use**

A client toolset is an Anthropic-defined group of tools whose calls your application executes, and the browser use tool (`browser_toolset_20260801`) is one. It doesn't support `strict: true`, `input_examples`, a code execution caller in `allowed_callers`, or the `fine-grained-tool-streaming-2025-05-14` beta header on the request. Each produces `invalid_request_error` from the Claude API. This entry, for instance, is rejected:

```json
{ "type": "browser_toolset_20260801", "strict": true }
```